An owner at a bicycle-fitting software company is about to let Claude load skills that the company's connectors supply, and asks a developer what new data that creates and whose key encrypts it.

With customer-managed encryption keys (CMEK) on Claude Enterprise, chat content is encrypted with the company's key, and that includes skills and plugins. Turning on skills from connectors adds two records that stay under Anthropic's key:

- **The cached skill list.** Anthropic caches one per connector. It holds each skill's frontmatter, such as name and description, and the paths, sizes and hashes of the skill's files.
- **Saved approvals.** When a user picks **Always allow** to let Claude load a skill, Anthropic saves the choice for that user with the connector's ID and the skill's name and version.

Both records depend on the owner enabling skills from connectors.